**Q: I'm pulling our org out of Claude Code's managed settings, so I assume `parentSettingsBehavior` should be deleted everywhere along with it. Correct?**

Not everywhere. Leave `parentSettingsBehavior` unchanged on any computer, SSH host, or WSL distribution where two things are true: some other managed setting is still in place, and Claude Desktop runs sessions there on your organization's provider.

The reason is what happens without `"merge"`. Claude Code then, by default, ignores the policy that Claude Desktop hands to its sessions, and the sandbox for Code sessions is part of that policy.

On machines that don't meet both conditions, remove `parentSettingsBehavior` if you set it for the Enterprise Admin Console.